A brewery's taproom kiosk recommends beers and checks what is on tap through a tool. The designer wants a "preparing lookup" badge while Claude writes the tool call. The developer currently guesses the moment by searching streamed output for an opening brace.

Claude's Messages stream marks these boundaries itself. A reply is made of content blocks. `content_block_start` fires when a new text or `tool_use` block begins, and `content_block_stop` fires when a block is complete. In the TypeScript SDK, with `stream` from `client.messages.stream(...)`, the start event exposes the block's type:

```typescript
let badge = false;
for await (const event of stream) {
  if (event.type === "content_block_start") {
    badge = event.content_block.type === "tool_use";
  } else if (event.type === "content_block_stop") {
    badge = false;
  }
}
```

`content_block_stop` closes one block only. The reply as a whole is complete at `message_stop`.